Farah builds an iPhone app for music teachers and would like it to process the video frames of three-hour Zoom workshops on the phone itself.

The Raw Recording guide in the Zoom plugin, a partner-built Claude plugin in Anthropic's knowledge-work-plugins repository, says raw data access on iOS is more limited than on desktop. Its example creates a `ZoomVideoSDKVideoCanvas`, assigns a delegate, and receives each frame as a `CVPixelBuffer`:

```swift
let canvas = ZoomVideoSDKVideoCanvas()
canvas.delegate = self

func onRawDataFrameReceived(_ pixelBuffer: CVPixelBuffer) {
    // Process video frame
    // Note: Performance-intensive on mobile
}
```

The guide lists three limitations for iOS: higher battery consumption, a possible impact on app performance, and the fact that the approach is not recommended for long recordings. Farah's long workshops are the kind of recording that the last warning covers.